`client.join(topic, signature, userName)` enters a Zoom Video SDK session in the Next.js App Router example of the Zoom plugin, a partner-built Claude plugin in Anthropic's knowledge-work-plugins repository. Before the call, the component POSTs the topic and role to `/api/signature` to obtain the signature, a signed JWT. After the join completes, it gets the media stream with `client.getMediaStream()`.

```tsx
const res = await fetch('/api/signature', {
  method: 'POST',
  headers: { 'Content-Type': 'application/json' },
  body: JSON.stringify({ topic, role: 1 }),
});
const { signature } = await res.json();

await client.join(topic, signature, userName);
const mediaStream = client.getMediaStream();
```